Lucia, a student following along on her first Rust project, has typed in all the code for a weather helper that Claude can call. She now needs a runnable program and has no idea where it will land on disk.

Her project is the Rust weather server from the Model Context Protocol (MCP) tutorial (revision 2026-07-28, `rmcp` crate), which exposes the tools `get_alerts` and `get_forecast`. It is built with one command:

```bash
cargo build --release
```

The compiled binary is placed at `target/release/weather`. That location matters for the next step, because Claude for Desktop, acting as the MCP host, launches the server by running this binary. Lucia enters its absolute path as the `command` in `claude_desktop_config.json`. On Windows, the path she enters must end in `weather.exe`.